Scheduled tasks in Claude each have their own approval mode. For a task that uses the Microsoft 365 connector, select **Manual** if you want to approve changes yourself. When Claude asks for approval and you select **Allow for all scheduled runs**, later runs can use that tool without asking. To reverse this, open the scheduled task, set it to **Manual**, and remove any approval listed under **Always allowed**.